**Prompt caching is late-stage polish, right?**

*My plan for our Claude API service is to settle the model and effort level, then consider caching near the end if there's time.*

Reverse that plan. Prompt caching is a free-win lever on the Claude API, meaning that it lowers what you pay without lowering output quality. It belongs in the first round of changes, alongside input-token hygiene, loop hygiene, output-token hygiene and batch processing. Effort and model choice are tradeoffs that exchange cost for intelligence, and they come last. Caching also isn't a temporary experiment: once enabled, it should stay on permanently, including while you later tune the tradeoff levers.